Retiring an API key from a project that uses the Claude SDK or the `ant` CLI takes two steps, a removal and a check. First, unset the `ANTHROPIC_API_KEY` environment variable in every place the code runs, since any place that still has it keeps using the key. Second, ask the CLI which credential it uses now. The command that reports this is `ant auth status`:

```bash
ant auth status
```